**Design note: a code-inspection subagent for Claude Code**

**Goal.** A regular (non-fork) subagent that examines the codebase and reports back without running shell commands.

**Choosing between the tool fields.** A subagent definition has `tools` and `disallowedTools`. Leaving both empty would let it inherit everything available to subagents, including Bash. Setting only `disallowedTools` would block the tools named there. We chose `tools` alone, listing Read, Grep and Glob, so the subagent receives those and Bash stays off. Should someone later add `disallowedTools`, it takes precedence and removes any tool appearing in both.

**`memory` stays disabled.** Turning it on would add Read, Write and Edit to the listed tools, which would let the inspector change files.

**Two limits on the list.** A tool unavailable to subagents is never granted, listed or not. In the other direction, auto mode on Claude Code v2.1.271 or later supplies `SubagentHandback`, the tool that delivers the final report, to most subagents other than forks, even when it is unlisted or disallowed.

**Permissions.** Starting the subagent triggers no prompt. Its own calls are checked against our rules while it runs, so deny rules in settings are a second control. One entry keeps it out of vendored code:

```text
permissions.deny
  Read(/vendor/**)
```

That format covers Read, Grep, Glob and LSP. The parallel format, `Edit(/src/**)`, covers Edit, Write and NotebookEdit.

**What the developer sees.** Subagents run in the background unless a foreground case applies. Prompts then reach the main session labeled with the requesting subagent, and Esc denies one call without ending the run. In the foreground, prompts match those of the main conversation and appear when each call happens.